# Interview question: how would you detect new bans on Claude Platform user profiles?

**The question.** A product creates one Claude Platform user profile per end customer. Anthropic can open an enforcement action, meaning a restriction or a ban, on any of them. How do you notice?

**A weak answer.** "Subscribe to a webhook." Anthropic doesn't send webhook events when an action opens or ends.

**A strong answer** polls, and covers four points.

1. *The query.* List user profiles with two filters together, `enforcement_status[]=restricted` and `enforcement_status[]=banned`. That returns every profile with an open action.
2. *The stopping rule.* Request pages until `next_page` is `null`. A short page proves nothing: a response can contain fewer profiles than `limit`, or none, while the list still continues.
3. *The comparison.* Run the listing at regular intervals and compare each profile's `enforcement_status` and `enforcement_actions` with the last run. Save the actions if a history is wanted, because ended ones drop off the list.
4. *The disappearance.* A profile missing from the newest listing has two possible explanations: it shows no open action, or it was deleted.

**Follow-up: "What if I care about only one customer?"** Call `GET /v1/user_profiles/{id}`. The result is an object with `"type": "user_profile"`, the `uprof_` `id`, and both enforcement fields. Create, update and list responses carry those two fields as well.

**Follow-up: "Does the platform matter?"** It does. On Claude Platform on AWS, the enforcement fields don't always report actions, so an empty `enforcement_actions` there can miss one.